**Q: For bulk sentiment labeling with Claude's Message Batches API, should I cram all my texts into a single prompt? What does Anthropic's sample do?**

Anthropic's end-to-end Python example sends a separate request for each text. Every request gets a numbered ID, `custom_id=f"classify-{i}"`, and a short prompt that asks for a one-word label:

```python
requests = [
    Request(
        custom_id=f"classify-{i}",
        params=MessageCreateParamsNonStreaming(
            model="claude-haiku-5-5",
            max_tokens=1024,
            output_config={"effort": "low"},
            messages=[{
                "role": "user",
                "content": f"Classify as positive/negative/neutral (one word): {text}"
            }]
        )
    )
    for i, text in enumerate(items_to_classify)
]
batch = client.messages.batches.create(requests=requests)
```

A batch holds up to 100,000 requests or 256 MB. The `max_tokens` value allows for the fact that Claude Haiku 5.5 thinks by default and that thinking counts toward the limit.